**Managed profile that selects the Claude API without a credential**

A Claude Desktop managed profile can set `inferenceProvider` to `anthropic`, which sends inference to the Claude API, and leave out both a static key (`inferenceAnthropicApiKey`) and a credential helper (`inferenceCredentialHelper`). Users on those devices sign in with Claude Console, and each one picks the Console organization that is billed for their usage. Someone who had already signed in with Claude Console keeps that sign-in, along with the organization they picked, until the app next asks them to sign in.